A design-minded engineer wants to add a new card to a sample analyst chat and is unsure which folders are safe to change by hand. In the assistant-ui × Claude Managed Agents quickstart, four locations hold copy-in components, meaning code that assistant-ui copies into the project:

- `components/assistant-ui/`
- `components/ui/`
- `hooks/`
- `lib/utils.ts`

They were added with `npx assistant-ui add ...`, and the quickstart's CLAUDE.md says to regenerate them rather than hand-edit them. The UI that belongs to the quickstart itself goes in `components/tool-uis/` and `app/`.

He therefore writes his new card in `components/tool-uis/`. If one of the copied components needs refreshing, he regenerates it with the assistant-ui command.